**One request shape for API keys, OAuth and payments in MCP**

Collecting an API key, entering an OAuth authorization flow and entering a payment flow all look alike on the wire for a Model Context Protocol (MCP) server: the URL and the message are the only parts that differ. The shared shape is a URL mode elicitation (specification version 2026-07-28), shown here for the API key case:

```json
{"method": "elicitation/create", "params": {"mode": "url", "url": "https://mcp.example.com/ui/set_api_key", "message": "Please provide your API key to continue."}}
```

A consenting user leads the client to answer `{"action": "accept"}`, which signals consent and not completion.